A regulatory affairs specialist at a small device company has to estimate how long the part of a draft trial plan describing who can take part will be, and how it will be divided.

The clinical-trial-protocol skill, a Claude Code skill in Anthropic's GitHub repository anthropics/healthcare, answers this in its Step 2 subskill, Clinical Protocol Foundation (`references/02-protocol-foundation.md`). It tells Claude to generate Section 5, Study Population, with a target of about 200 lines, and calls it a critical section requiring detailed criteria. Five subsections carry their own line targets: 5.1 Inclusion Criteria (100), 5.2 Exclusion Criteria (60), 5.3 Lifestyle Considerations (20), 5.4 Screen Failures (20) and 5.5 Strategies for Recruitment and Retention (30). Inclusion criteria get the largest share. The section is written into `waypoints/02_protocol_foundation.md`, a preliminary draft that does not constitute FDA or IRB approval.